A practice manager at an Australian firm is asked by the partners which search provider, if any, their staff could reach through Claude, and what that provider says about itself. He needs a short, accurate line for his note.

InfoTrack answers the question. Its listing in the Claude marketplace opens with the sentence "Access Australia's leading legal, property, and compliance search platform through Claude." The word "leading" is the listing's own description, so the manager attributes it to the listing in his note and does not present it as an independent ranking. The practical point is that the InfoTrack plugin connects Claude to that platform for three kinds of search: legal, property and compliance. The listing is at claude.com/marketplace/plugins/infotrack and carries an "Add to Claude" link.